For registering an MCP client with an authorization server, the Model Context Protocol specification revision 2026-07-28 favored Client ID Metadata Documents. Some authorization servers lack support for them, and for those servers a backwards-compatible option is still available. That option is the OAuth 2.0 Dynamic Client Registration Protocol, which the same revision deprecated as a client registration mechanism.